# Reference: Tools in the Windsor.ai for Social Media Connector

Windsor.ai for Social Media is a Claude marketplace connector for analyzing and posting organic social content on Instagram, Facebook, TikTok, YouTube, LinkedIn, Threads and Google Business Profile. It also handles replies to comments and reviews and makes updates to videos and listings. The connector exposes 18 named tools, grouped here by the verb that begins each name.

**Names beginning with `get` (13 tools)**

- `get_connector_authorization_url`
- `get_connector_connect_info`
- `get_connectors`
- `get_current_user`
- `get_custom_fields`
- `get_data`
- `get_destination_setup_info`
- `get_destination_tasks`
- `get_destinations`
- `get_fields`
- `get_options`
- `get_subscription_url`
- `get_windsor_login_url`

**Names beginning with `create` (2 tools)**

- `create_custom_field`
- `create_destination_task`

**Remaining names (3 tools)**

- `contact_windsor`
- `execute_action`
- `list_actions`

None of the 18 names refers to a particular social platform. Two names mention actions, `list_actions` and `execute_action`. Two mention custom fields, `create_custom_field` and `get_custom_fields`. Four mention destinations: `create_destination_task`, `get_destination_setup_info`, `get_destination_tasks` and `get_destinations`.

**Scope of the tools**

The connector's marketplace listing says: "It connects only your social sources, so tools stay on task." Paid ads are handled by adding a different connector, either Windsor.ai for Paid Media or the main Windsor.ai connector.